**LLM-based re-ranking**

LLM-based re-ranking, as taught in the Claude Academy course "Claude with Amazon Bedrock", is a post-processing step in a retrieval pipeline. It runs after the results from a vector index and a BM25 index have been merged into one list. The merged search results go to Claude, and Claude reorders them according to how relevant each one is to the user's question. Both searches and the merge still happen as usual, and re-ranking is an extra step that follows them.